An interceptor that chooses its own Claude API version needs a one-word edit when you leave v2 of the Java SDK for the release that uses API version `2026-10-21`. The default `anthropic-version` header is now set before interceptors run, so `putHeader` would add a second value.

```java
// Before
request.toBuilder()
    .putHeader("anthropic-version", version)
    .build();

// After
request.toBuilder()
    .replaceHeaders("anthropic-version", version)
    .build();
```

The method to call on the builder is `replaceHeaders`.